After a messy merge, one part of a school district's Angular admin tool stopped working: the module for a single Form.io resource holding bus routes. The rest of the app runs fine, so the developer on call wants to fix that one module and leave everything else alone.

The Form.io plugin for Claude has a skill with exactly that scope. formio-angular-resources is an Angular-explicit extension sub-skill of the Form.io skill library. It adds, regenerates or repairs one resource NgModule in an Angular workspace.

There is a condition to check first: the skill is for a workspace whose `AppModule` already has `FormioAppConfig` wired. If the district's `AppModule` meets that condition, the bus route module is a repair or regenerate case. A new resource module would be the add case.